**Q: My `PreToolUse` hook defers a tool call so that a person can look at it in our web app. How do I find out what was deferred, and how does the TypeScript Agent SDK pick up afterwards?**

After a `PreToolUse` hook returns `permissionDecision: "defer"`, the `SDKResultMessage` comes back with `stop_reason: "tool_deferred"`. Its `deferred_tool_use` field describes the pending call with `id`, `name` and `input`.

```typescript
if (message.type === "result" && message.subtype === "success" && message.deferred_tool_use) {
  const { id, name, input } = message.deferred_tool_use;
  const sessionId = message.session_id;
}
```

Show those details in your own interface. To carry on, resume using the same `session_id`.